**Our worker containers get recycled, and the new one rebuilds its config before continuing each chat. Could that cost Claude its earlier reasoning?**

Yes. If the new worker re-derives both the system prompt and the tool definitions, the Claude API sees the preserved-thinking break `system_and_tools_changed`, with kind `multiple`. The prefix before the replayed `thinking` blocks has changed even though no message was touched. A connector that lands on request 2 produces the same break.

The `prefix_diff.py` script confirms it by showing a system change and a tools change together, with the messages identical. Inspect your startup, resume and reconnect paths. Persist the prompt and tool text with the conversation, and replay that stored text after every restart and across model switches as well.